**`/risk-assessment` (Operations plugin for Claude)**

`/risk-assessment` is a skill that ships with the Operations plugin for Claude. Its job is to identify, assess and mitigate operational risks. When it runs, each risk gets a score on two dimensions, likelihood and impact, and the skill lists mitigations with an owner attached. It is one of the skills suggested as a starting point for a vendor risk review in Claude Cowork.